Three buffers make up a raw I420 video frame in the Zoom Video SDK for Windows: a Y plane for luminance, read with `GetYBuffer()`, and U and V planes for chrominance, read with `GetUBuffer()` and `GetVBuffer()`. All three are `char*`. The frame's dimensions come from `GetStreamWidth()` and `GetStreamHeight()`, its rotation (0, 90, 180 or 270) from `GetRotation()`, and its timestamp from `GetTimeStamp()`. The trio `CanAddRef()`, `AddRef()` and `Release()` covers reference counting. The type carrying these methods, in the Zoom plugin's Windows API reference, is `YUVRawDataI420`.